**`high` scan effort and repeat scans on large repositories**

In the Claude Security plugin for Claude Code, `high` scan effort and a second scan are the two remedies for a scan of a large repository that finds less than you expected. Scan effort sets how deep a scan goes, with `medium` as the default. Raising it to `high` can report findings that one `medium` scan doesn't, and so can scanning again. You can use either remedy alone or combine them.